**How long does Claude Code wait before it tells me the API has gone quiet? The message I see looks different from the one I remember.**

Both the wording and the timing changed in Claude Code 2.1.185. The stream-stall hint, the notice shown when a streaming response goes silent, now reads "Waiting for API response · will retry in …". Before that release it read "No response from API · Retrying in …". Version 2.1.185 also doubled the threshold: the hint appears after 20 seconds of silence, where earlier versions showed it after 10 seconds.